Before a GitHub workflow can exchange its OIDC token for Anthropic access, GitHub Actions has to be registered as an issuer, using the URL `https://token.actions.githubusercontent.com` and the JWKS source `discovery`. An admin of the Anthropic organization does this once, in the Claude Console at Settings → Workload identity. Registering the issuer is the opening step of the Workload Identity Federation setup used by Claude Code Action (`anthropics/claude-code-action`).